**Upload now, pick the retention period later: possible with Claude files?**

*Our users choose how long a document stays available on a settings screen after the upload finishes. I planned to update the expiry from Java at that point.*

That order won't work. A Claude Files API file's lifetime has to be decided at upload. The Java SDK sets it with `expiresInSeconds` on `FileUploadParams`; the value counts from the upload and can't be changed later. Ask for the user's choice first, then upload:

```java
FileMetadata meta = client.files().upload(
    FileUploadParams.builder()
        .file(Paths.get("/path/to/doc.pdf"))
        .expiresInSeconds(chosenSeconds)  // a long, 3,600 to 7,776,000
        .build());
```

Keep in mind that expiry isn't a guaranteed-deletion control. The Files API is out of beta, and this header-free call needs SDK 2.56.0 or later.